"The API accepted my rule, so it must be safe," says a developer of a wedding-planning chatbot. His builds run on a lesser-known hosted CI vendor, and his rule for keyless Claude API access checks only that the branch is main.

Acceptance proves little here. In Workload Identity Federation, an issuer is the service that signs workload identity tokens, and a hosted CI service's issuer signs them for many customers. A federation rule that doesn't name your own organization, project, or repository on that platform would accept tokens from every one of those customers.

The Claude API rejects such rules on certain shared issuers, GitHub Actions and GitLab.com among them. For other issuers, that check isn't something to rely on. The developer should add a match that names his own organization, project, or repository to every rule on this issuer.